An identity provider can be described to Claude Code in two ways for company sign-in to an LLM gateway. An administrator either gives its issuer URL in `issuer`, or gives both its authorization endpoint in `authorizationUrl` and its token endpoint in `tokenUrl`. Setting just one of those endpoints leaves `issuer` mandatory. Whichever route is taken, the provider's client ID must be supplied in `clientId`. All four are string fields of the managed `inferenceIdpOidc` object, available from Claude Code v2.1.347.